The state object of client-side fallback, the beta Claude Platform SDK middleware that retries refused requests on a list of fallback models, records which model answered in a conversation. It should not be shared between clients. If it is shared with a middleware that has a longer fallback list, the SDK reports that the state's index is out of bounds. Giving each client a separate state object fixes the error.